**Finished beehive audio reports stay in the prompt**

A beekeeping app analyzes hive recordings with a slow classifier, exposed to Claude as an async tool on the Messages API, and also makes quick weather lookups. The developer turned on automatic removal of old tool output. The weather lookups disappear as expected, but classifier reports from calls that finished long ago remain.

This is how context editing behaves with async tools. The feature is supported, but its tool result clearing edit, `clear_tool_uses_20250919`, leaves every async call and all its results in place, even after the call has ended. The developer should budget prompt space on the assumption that each classifier call and its results stay. There is a caching consequence too: those results can hold the prompt over an `input_tokens` trigger, so ordinary results get cleared repeatedly and the cache is invalidated each time. Setting `clear_at_least` clears in larger batches.